# Worked Example: A Report Agent That Remembers Each Project

A team runs one report-writing agent on Claude Managed Agents for twelve projects, using cloud sandboxes. They want notes from one session to be available in the next, so they use memory stores, a public beta feature that persists small text documents across sessions.

**Dividing the memory.** Twelve project stores cannot all go on one session, since the cap is 8 stores per session. They do not need to. One store per project with a shared agent config is a supported pattern, so each session attaches the store for its own project:

```python
session = client.beta.sessions.create(
    agent=agent.id,
    environment_id=environment.id,
    resources=[
        {
            "type": "memory_store",
            "memory_store_id": project_store.id,
            "access": "read_write",
            "instructions": "Project notes. Check before starting any task.",
        }
    ],
)
```

In this Python call, `project_store` is the existing store for the current project.

**Telling the agent.** The team leaves their shared prompt unchanged. The platform injects a short description of the mount into the system prompt automatically, listing its name, path, `instructions` and access.

**During the session.** The store is mounted at `/mnt/memory/<store-name>/`. The agent can search earlier notes with `grep`, open them with `read`, and revise them with `edit`. Those are ordinary file tools, and no dedicated memory tool exists.

**Afterward.** Any edit made under the mount is persisted to the project's store and recorded as a memory version, an immutable `memver_...` snapshot. If the team's application later corrects the same note through `memories.update`, that change yields a version in the same manner.